A freelance consultant wants to try AI-run customer interviews for a client but has no budget approved yet. She would like to see a few real summaries before asking the client to pay for anything.

Tracy AI Interviewer, Qode's AI interviewer in the Claude marketplace, allows a small trial: its listing says, "Your first 3 interview results are free." A result shows whether a participant completed the interview and summarizes their answers against the fields the host chose. The free allowance is counted in results. The consultant needs a Tracy AI Interviewer account, which signing in from Claude for the first time creates. She can then save an interview, invite participants, and read her first 3 results at no charge.